**Sideways, grainy, 150 px wide: why did Claude invent details?**

*Hey all, I fed Claude Haiku 4.5 a little rotated snapshot of a bolt tray. It described parts that aren't there, and the total was off too.*

That picture combines several known weak spots of Claude's vision. Hallucinations and mistakes can occur when an image is low quality, rotated, or very small, meaning under 200 pixels, and yours is all three. Send a clearer, correctly oriented, larger version.

The wrong total is a separate limitation. Claude's object counts are approximate and won't always be exact, particularly when there are many small objects, as with a tray of bolts. Use the number as an estimate and verify it where precision matters.